**Q: Some of our project information lives in a service with no command-line tool. Can Claude Code still reach it, and how would I know the connection was added?**

For systems without a CLI, Claude Code connects through MCP, an open standard in which a server supplies tools to Claude. You add a server from your shell. This command adds the Notion server over HTTP:

```bash
claude mcp add --transport http notion https://mcp.notion.com/mcp
```

To see it, start a new Claude Code session in the project where you added the server and run `/mcp`. Both conditions matter: use a new session, and open it in that same project. Keep in mind that each connected server adds its tool names and instructions to the context.